**Tool runner: turn off its default thread for client-side fallback**

The tool runner in the Claude SDKs uses a message thread unless told otherwise. A message thread keeps one model, which matters once the client-side refusal fallback middleware (beta) is registered. That middleware retries a refused request under another `model` while preserving `thread`, so the retry of a request that continues the thread ends in `thread_fingerprint_mismatch`. Turn off the tool runner's thread whenever the two features are combined.